**Lab exercise: a Python test fixture for server-side fallback usage**

This exercise checks how code reads a Claude API response after server-side fallback, the beta feature that retries a refused request on another model. The fixture is the parsed `usage` object as a plain Python dictionary, and `FALLBACK_MODEL_ID` stands in for the model that answered.

```python
usage = {
    "input_tokens": 412,
    "output_tokens": 264,
    "iterations": [
        {"type": "message", "model": "claude-fable-5",
         "input_tokens": 535, "output_tokens": 0,
         "cache_read_input_tokens": 0, "cache_creation_input_tokens": 0},
        {"type": "fallback_message", "model": "FALLBACK_MODEL_ID",
         "input_tokens": 412, "output_tokens": 264,
         "cache_read_input_tokens": 0, "cache_creation_input_tokens": 0},
    ],
}

declined, answered = usage["iterations"]
assert answered["type"] == "fallback_message"
assert usage["input_tokens"] == answered["input_tokens"]
assert usage["output_tokens"] == answered["output_tokens"]
assert usage["input_tokens"] != declined["input_tokens"] + answered["input_tokens"]
```

**What the assertions show.** The top-level counts mirror the answering attempt and exclude the 535 input tokens of `claude-fable-5`. Each attempt's numbers, including both cache fields, live in `usage.iterations`.

**What the fixture can't show.** Nothing in the `declined` entry says whether it was charged, because declined attempts report tokens in either case. This one stopped before any output, so it is billed only in the billed categories. Production code finds the category in `trigger.category`, on the `fallback` block following the declined attempt.

**Follow-up task.** Log `output_tokens` from each `fallback_message` entry across real traffic. If fallback answers run longer than you want to pay for, cap them in the request: put `max_tokens` or `output_config.effort` on the matching entry in the `fallbacks` field, which restricts how much that fallback model writes.